**Q: I'm writing a parser for computer-control tool calls in the Claude API's beta Messages endpoint. Does every action have its own structure?**

The outer structure is shared. In the Claude API beta Messages reference, computer toolset blocks such as `BetaComputerDoubleClickToolUseBlock`, `BetaComputerHoldKeyToolUseBlock`, `BetaComputerKeyToolUseBlock` and `BetaComputerLeftClickDragToolUseBlock` all carry `type: "tool_use"`, an `id` string matching `^[a-zA-Z0-9_-]+$`, a `name` giving the action, `toolset_name: "computer"`, an `input`, and an optional `caller`. The `input` is the action-specific part, and `name` tells you which input type to expect. A `key` call looks like this, with an illustrative `id`:

```json
{
  "type": "tool_use",
  "id": "example_id_1",
  "name": "key",
  "toolset_name": "computer",
  "input": {"text": "ctrl+s"}
}
```